# How to log a dynamic workflow's progress in Python

A Claude Code dynamic workflow (Claude Code v2.1.154+, bundled with `claude-agent-sdk` 0.2.90+) runs its subagents in the background, but the `query()` stream of the Python Agent SDK keeps delivering events as they work. A small logger makes the run visible.

**1. Write your own handler.** Workflows add two event types to the stream, `TaskProgressMessage` and `TaskNotificationMessage`. The Claude Cookbook's `agent_visualizer` helpers do not handle either.

**2. Catch the launch.** Look inside each `AssistantMessage` for a `ToolUseBlock` named `Workflow`. Its `script` input is the JavaScript orchestration script Claude generated.

**3. Throttle progress.** A `TaskProgressMessage` shows up every few seconds. Its `usage` dict holds `tool_uses`, `total_tokens` and `duration_ms`. Printing only after about eight new tool calls keeps the log short.

**4. Print notifications.** A `TaskNotificationMessage` has a `status` and a `summary`.

```python
last = 0
async for msg in query(prompt=prompt, options=options):
    if isinstance(msg, AssistantMessage):
        for block in msg.content:
            if isinstance(block, ToolUseBlock) and block.name == "Workflow":
                script = block.input.get("script", "")
                print(f"Script: {len(script.splitlines())} lines")
    elif isinstance(msg, TaskProgressMessage):
        tools = msg.usage.get("tool_uses", 0)
        if tools - last >= 8:
            last = tools
            tokens = msg.usage.get("total_tokens", 0)
            seconds = msg.usage.get("duration_ms", 0) / 1000
            print(f"{tools} tool calls | {tokens:,} tokens | {seconds:.0f}s")
    elif isinstance(msg, TaskNotificationMessage):
        print(f"[{msg.status.capitalize()}] {msg.summary}")
```

The division by 1000 converts the millisecond duration to seconds. Here `options` is a `ClaudeAgentOptions` whose `allowed_tools` includes `"Workflow"`, and `prompt` asks Claude to use a workflow.